Customer traffic determines where an exception applies to the records of Anthropic's data access. If you offer Enterprise Frontier Safeguards to your customers, only the organization carrying that traffic falls under different rules, and no other organization of yours does. This is true across Claude Platform on AWS, Claude Platform, and Claude Models on Google Cloud (Anthropic managed). The rules in question are those of Access Transparency.